YUV420P is the format of raw video captured with the Zoom Video SDK for Linux, per the Zoom plugin's Video SDK Linux guide in anthropics/knowledge-work-plugins. The guide plays such a file with ffplay, declaring it as raw video in that pixel format. Its example uses 640x360, and the resolution should be adjusted as needed:

```bash
ffplay -f rawvideo -pixel_format yuv420p -video_size 640x360 output/video/video.yuv
```